**Decision guide for leaders rolling out AI, based on Cyera's experience with Claude Cowork**

These recommendations come from Joe Tustin, Principal Technologist for Applied AI at the AI security company Cyera, and Steve Klementowski, its VP of AI, speaking about Cyera's company-wide Claude deployment.

**If you want employees to be proficient with AI:** make sure leaders accept that learning the tools takes time. Tustin said that time will come out of either the "work bucket" or the "personal bucket," so a company that wants proficiency has to invest in enablement.

**If some employees need hands-on help:** consider Cyera's approach of open live sessions. It ran 18 hours of livestreaming that people could join at any point to solve problems with Claude in real time. Tustin reported that participants had an "aha moment," such as finding themselves ready for an important call.

**If you are worried about shadow AI** (employees using AI tools on their own initiative): Tustin's advice is to create a sandbox environment to test in. He does not regard shadow AI as a bad metric, since it shows a company has innovative employees who see the possibilities in front of them.

**If one person's agent has become important to others:** recognize the limit of a personal setup. Klementowski called Claude Cowork great as a personal agent, and Tustin said teamwork requires different functionality, such as a team agent. The agents of people who support executives produce a lot of work, and he asked what happens when that person goes on vacation and the laptop is closed.

**If such an agent should serve the whole business:** Tustin suggested that a "graduation" process may be needed, taking it from one person's tool to something usable without that person's help. He described graduation as earned, through traditional software engineering gates that make sure agents last.